Claude, Cursor, Windsurf and Gemini can all reach the same incident management platform, Rootly, because each of them can act as an MCP client, an application that connects to an MCP server. Other MCP clients are covered as well, according to the Claude marketplace listing for the Rootly connector. The component that provides this access to all of them is the Rootly MCP server.